Dispatch was a limited beta feature of Claude Cowork. It let a person send Claude a message from a phone and have Claude do the work on that person's computer. Dispatch has been retired. Once it turns off for an account, the user can no longer message it or pair a new phone, so it is not an option for new phone-to-computer work.